**What a cloud thread can use in a Claude project**

Projects are in public beta on Pro, Max, Ultra, Team, and Enterprise plans. A project is one ongoing conversation in which Claude starts a thread for each task you hand it. A thread runs as a cloud session unless you let Claude run it on your computer, and the place where it runs decides which tools it has.

A cloud thread has no access to skills, MCP servers, plugins, or tools that exist only on your machine. A thread that Claude runs on your machine through Remote Control is the opposite case: it works with whatever is installed there. For cloud threads, each kind of extension has its own route.

*Skills* come from your claude.ai account. Enable a skill there and cloud threads load it, apart from some threads in a self-hosted environment.

*Plugins* are also enabled at the account level, on the page claude.ai/customize/plugins. The cloud threads that Claude starts load the plugins enabled there.

*MCP tools* arrive through connectors. A connector is an MCP server that you connect to your claude.ai account once, at claude.ai/customize/connectors, and cloud threads draw their MCP tools from those connectors.

*Command-line tools and packages* follow a different path. They belong in the setup script of the cloud environment, which installs them before Claude starts.

Three of the four routes therefore pass through the claude.ai account, and one passes through the environment. A developer whose laptop holds a skill, a plugin, an MCP server, and a command-line linter would enable the first two on the account, connect the third as a connector, and add the linter to the setup script.